"Why not watch the tool calls form as well?" asks the developer of a bike-shop inventory helper built on Claude Managed Agents. Incremental reply text already works, so they add `agent.tool_use` to the list of things to preview, and the stream request comes back with a 400.

The list is the `event_deltas[]` query parameter, which turns on live previews for one stream connection. It accepts exactly two values, `agent.message` and `agent.thinking`. Any other event type returns a 400, and so does a request with more than 100 values. A valid Python call naming both looks like this:

```python
stream = client.beta.sessions.events.stream(
    session_id=session.id,
    event_deltas=["agent.message", "agent.thinking"],
)
```

Tool use and tool results are never previewed. The helper can still show them from the ordinary `agent.tool_use` and `agent.tool_result` events on the stream.